# Troubleshooting: HTTP 400 from `/v1/organizations/spend_limits/effective`

**Symptom.** A call to List Effective Spend Limits, a beta organization endpoint of the Claude API, comes back with status 400 instead of the report of members' limits and spend.

**Look past the status line.** The code that is specific to this endpoint sits inside the JSON response body, at the path `error.details.error_code`. Print the body and read that value before changing anything in the request.

**If the value is `organization_type_not_supported`.** This code arrives with HTTP status 400. The endpoint serves Claude Enterprise organizations and does not support Claude Console organizations, so check which kind of organization the request was made for. Adjusting `limit`, `page`, `period[]` or `user_ids[]` does not address the type of organization.

**If that value is not there.** `organization_type_not_supported` is the one error code listed specifically for this endpoint, but it is not the only possible failure. Like any Claude API method, List Effective Spend Limits can also return the general HTTP errors, and those should be handled as they are for any other call.

**Reduce the request to its minimum.** To rule out a mistake in your own filters, remove all query parameters and run the bare call. It needs no request body:

```bash
curl https://api.anthropic.com/v1/organizations/spend_limits/effective \
    -H 'anthropic-version: 2026-10-21' \
    -H "Authorization: Bearer $ANTHROPIC_API_KEY"
```

Confirm that `ANTHROPIC_API_KEY` is set in the shell, since its value is what follows `Bearer` in the `Authorization` header. Once the bare call succeeds, add the filters back one at a time, keeping `limit` between 1 and 1000 and `user_ids[]` to at most 100 entries.